**OTLP/HTTP transport for Office agents telemetry**

OTLP/HTTP, the OpenTelemetry Protocol carried over HTTP, is how Office agents send telemetry to a custom OpenTelemetry collector. The data goes to this path on the organization's endpoint:

```
{your_url}/v1/traces
```

gRPC isn't supported, because the Office agents add-in runs in an Office WebView. For Claude Enterprise (OAuth) organizations, a gRPC endpoint is rejected at configuration time. Custom collectors are also available to direct-provider deployments on Amazon Bedrock, Google Vertex AI, or a gateway.